**I've been clicking around our Claude Enterprise account looking for Security Center. Where does it live, and who is allowed in?**

Security Center is on the web, under Organization settings > Security posture. Note that the menu item is labeled "Security posture" rather than Security Center. Access in Claude Enterprise goes to Owners, the Primary Owner, and members whose custom role includes Security posture access. If you are a member rather than an Owner or the Primary Owner, check whether your custom role includes that access. The page lets you review the organization's security settings for chat, Cowork, and Claude Code.